# Worked example: reading Claude Desktop's SSH sandbox events

An administrator has set `sshHostSandboxUnavailable` to `refuse` in Claude Desktop, so that Code sessions over SSH stop on hosts where the policy's sandbox can't start. The collector then holds three `desktop_ssh_sandbox_check_failed` events, each with `backend_kind` set to `ssh`. Session IDs are shortened to letters.

| `session_id` | `reason` | `refuse_set` |
|---|---|---|
| A | `overridden` | `true` |
| A | `overridden` | `true` |
| B | `cannot_start` | absent |

**How many sessions?** Two. A session may send the event repeatedly, so the administrator counts distinct `session_id` values.

**Session A.** With `refuse_set` at `true`, Claude Desktop sent the requirement when the session started. No host name is in the event, so the administrator asks the user shown by the user attribution attributes. That user's host lists commands in `sandbox.excludedCommands`. Clearing the `overridden` warning takes removing those entries from the SSH user's `~/.claude/settings.json` and from the Claude Code managed settings that apply on the host. Setting `parentSettingsBehavior` to `"merge"` wouldn't remove it.

**Session B.** The absent attribute means the requirement wasn't sent with this start. Possible explanations include a process that started before the key was set and a launcher that locates Claude Code itself.

**Other attribute values.** `reason` can also be `unsupported` or `unknown`. The event may carry `sandbox_on`: `false` for no sandbox running, `true` for a sandbox that Claude Desktop can't match to the policy, and nothing when Claude Code doesn't say.

**What the table can't show.** Refused starts send no event, and neither do sandboxes that pass the check and fail later. Sessions missing from the table are therefore not proven to be sandboxed.